A fitness-coaching app uses Claude to answer workout questions. After a release that made the prompts much more elaborate, users report a longer wait before any reply begins. The developer's first instinct is to blame the network, and he wants a list of what else could be responsible.

The delay is time to first token (TTFT), the time a language model takes to generate its first unit of output after receiving a prompt. Four factors that can influence it are model size, hardware capabilities, network conditions and the complexity of the prompt. Network conditions are a fair suspect, but only one of several. Because the release changed the prompts, prompt complexity deserves a look as well. He can compare TTFT for the old and new prompts while keeping the model and network the same.